# How to search a set of contract clauses with `voyage-law-2` in Python

This procedure finds the clause that best answers a question, so that it can be handed to Claude as context. It uses Voyage AI embeddings, numeric vectors that represent meaning, because Anthropic does not provide an embedding model.

**1. Match the model to the material.** Voyage AI's domain-specific model for legal tasks is `voyage-law-2`. Finance-related tasks call for `voyage-finance-2`, while code retrieval and agentic coding call for `voyage-code-4`. Two further options depend on the shape of the content: `voyage-context-4` for chunk-level and document-level retrieval, and `voyage-multimodal-3.5` for text, images and video.

**2. Install the client.** Run `pip install -U voyageai` and set `VOYAGE_API_KEY`. A model API key from MongoDB Atlas needs version 0.3.7 or later.

**3. Embed each side with its own `input_type`.**

```python
import numpy as np
import voyageai

vo = voyageai.Client()

clauses = [
    "Either party may terminate with 30 days' written notice.",
    "Invoices are payable within 45 days of receipt.",
]
question = "How much notice is needed to end the agreement?"

clause_embds = vo.embed(clauses, model="voyage-law-2", input_type="document").embeddings
question_embd = vo.embed([question], model="voyage-law-2", input_type="query").embeddings[0]

best = np.argmax(np.dot(clause_embds, question_embd))
print(clauses[best])
```

The clauses are marked `"document"` and the question `"query"`. Do not drop the argument or set `input_type=None` in any retrieval use case, since the distinction can yield better vectors and better results.

**4. Know what the parameter adds.** Each clause is embedded with `"Represent the document for retrieval: "` placed in front of it, and the question with `"Represent the query for retrieving supporting documents: "`. Setting `input_type` is what causes these prompts to be prepended.